`Read` is the Claude Code built-in tool that reads the contents of files. Its permission behavior in Manual mode depends on where the file is: before reading most files outside your working directories, it asks you first. `Read` is also the exact string to use for this tool in permission rules, subagent tool lists and hook matchers.